**Python example for registering an S3 bucket with Enterprise Frontier Safeguards?**

Call `create` on `client.beta.organization.external_storage` in the Anthropic Python SDK. It creates an External Storage, Anthropic's record of the Amazon S3 bucket you plan to use for customer-owned storage:

```python
import anthropic

client = anthropic.Anthropic()

storage = client.beta.organization.external_storage.create(
    display_name="Claude retention",
    provider_config={
        "type": "aws",
        "account_id": "111122223333",
        "bucket_name": "acme-claude-retention",
        "region": "us-east-1",
    },
)

print(f"id: {storage.id}")
print(f"status: {storage.status.type}")
```

Replace the example account, bucket and region with your own. From the returned object, read `storage.id` for the identifier and `storage.status.type` for the status. Enterprise Frontier Safeguards is in beta, and the SDK adds the beta header on this request. Authenticate with an `org:admin` access token in `ANTHROPIC_AUTH_TOKEN`, with `ANTHROPIC_API_KEY` unset.